A resumed conversation on the Claude Messages API can leave Claude waiting for tool output that nobody will ever send. This can happen after a user cancellation or a process shutdown, if a tool call was last answered with `status: "running"` and the stored conversation is sent again. No API rule prevents it: with async tools, the feature that allows results to be delivered late, ending a running call is never mandatory, and the call's state is read only from the conversation.